**Q: New to Claude Tag. I can message Claude directly or mention it in a team channel. Is there a real difference, or is it the same assistant in two places?**

The difference is whose name Claude works under. In a direct message (DM), Claude acts as an extension of you: it uses your own account and your own tools, on work that only you will see. In a channel, Claude works under its own name. If you want Claude handling a personal task in your tools and as you, start in a Claude Tag DM. Keep in mind that a DM keeps the work with you, so colleagues can't see it or continue it from there.